**Reference Sheet: The 16 Tools of the Metaview Plugin for Claude**

Metaview, which calls itself "The AI platform for recruiting," is listed on claude.com in the Claude marketplace as a plugin that can be added to Claude. Its listing names 16 tools in one list. This sheet sorts them by the words that their names share.

**Conversation tools (2).** Both names end in "conversations":
- `search_conversations`
- `group_conversations`

**Field tools (3).** Two begin with "list" and one with "create":
- `list_fields`
- `list_field_values`
- `create_ai_field`

**Report tools (2).** One name begins with "create" and the other with "search":
- `create_report`
- `search_reports`

**Sequence tools (5).** This is the largest group in the Metaview plugin:
- `list_sequences`
- `manage_sequence`
- `list_sequence_candidates`
- `manage_candidate_sequence`
- `find_candidate_in_sequences`

**Tools beginning with "get" (3).** These names share a verb and differ in subject:
- `get_user_context`
- `get_chart_data`
- `get_enrichment_status`

**Permissions tool (1).** It appears last in the listing:
- `list_send_on_behalf_permissions`

The groups add up as 2 + 3 + 2 + 5 + 3 + 1, which gives the 16 tools on Metaview's listing. Two similar names are easy to confuse: `manage_sequence` and `manage_candidate_sequence` are separate tools. The same holds for `list_sequences` and `list_sequence_candidates`, and for `list_fields` and `list_field_values`. The listing opens with `get_user_context`, followed by the two conversation tools.